A backend developer adds a tool that shows Claude his app's configuration to help with debugging. One line of that configuration holds a database password, and he figures only Claude will read it.

That assumption is wrong for MCP servers, the programs that expose tools to Claude. The security reference of the `build-mcpb` skill, in Anthropic's `mcp-server-dev` plugin, points out that tool results flow into the chat transcript. Anything a tool returns can be seen by the user and by any log export.

Its instruction is brief: "Redact before returning." The handler should strip the password from the output before sending the result back. The same reference says config secrets should not be included in tool results or logged, and its pre-shipping checklist repeats that secrets are never logged or returned.